# Troubleshooting: Remove Workspace From Service Account (Claude API)

This entry covers problems with `DELETE /v1/organizations/service_accounts/{service_account_id}/workspaces/{workspace_id}`, the endpoint in the Claude API's beta organization API that takes a service account out of a workspace.

## The credential isn't accepted

Check what kind of credential the `Authorization` header carries. Admin API keys don't work here. The endpoint needs an OAuth access token that has the `org:admin` scope, and there are two ways to get one: run `ant auth login --scope org:admin`, or use a workload identity federation rule.

## The call returns HTTP 400

See whether `workspace_id` points to an archived workspace. Removal requests that target archived workspaces return 400.

## The call returns HTTP 403

Open the response body and read `error.details.error_code`. The endpoint has one error code of its own, `sandbox_egress_restricted`, which arrives in that field with status 403. The general HTTP errors that any API method can return are possible as well, so read the body before concluding which error occurred.

## The call returns 200, but the service account is still in the workspace

Find out whether the target is the default workspace. When the service account's membership there is implicit, the DELETE is a no-op: the status is 200 and the membership stays. When the membership was an explicit row, the row is deleted and the account falls back to the implicit `workspace_user` membership. Sending the request again won't help, because the repeat call hits the implicit membership and is a no-op.